The treasurer of an astronomy club wants a figure before approving speed tests on the club's stargazing assistant, which runs on the Claude API. Its developer has only a guess.

A measured latency search on an eval is priced in two phases, after fetching the current Models Overview and Pricing documentation. Before anything has run, the developer prices from token counts in the logs or the code and labels the range an estimate.

Once the baseline (the current setup) has run, it is priced from its measured cost per request. Every other configuration, meaning a combination of model, effort and thinking, is priced from about twenty requests spread over the task types. Those requests check that the API accepts the configuration, and they are read only for acceptance, tokens and seconds.